**How to finish a gap analysis with the reg-gap-analysis skill**

These are the closing steps that the reg-gap-analysis skill, in the privacy-legal plugin of Anthropic's claude-for-legal repository, sets for Claude once a regulation has been compared with the team's privacy policy and practice.

1. **Save a dated markdown document.** Its remediation plan table doubles as a tracker, and statuses are updated as items close.
2. **Write the document even when nothing is wrong.** A conclusion of "no gaps, we're compliant" is still recorded, because the file is useful evidence later that the team looked.
3. **State ambiguity openly.** The skill does not interpret unclear regulatory language authoritatively. Its model wording is: "Section X could be read as [A] or [B]. [A] is the conservative read. Suggest outside counsel if this is material."
4. **Add the citation-verification note.** This note says that an AI model generated the citations, that they have not been verified against a primary source, and that such citations are sometimes fabricated or misquoted. It directs the reader to check each one against a legal research tool, namely Westlaw, the firm's research platform or the issuing authority's website, and to begin with those carrying `verify` tags.
5. **End with the next-steps decision tree.** The tree follows the `## Outputs` heading of the plugin's CLAUDE.md configuration file. Its five default branches are draft the X, escalate, get more facts, watch and wait, and something else. They are a starting point to be customized to what the analysis produced, and the lawyer picks among them.

The work stops there: the skill plans fixes and does not implement them.